Update a Credential on Claude Platform on AWS can set a vault credential's `display_name` and patch its `metadata` in one curl call. The endpoint is in beta. This request goes to the regional `api.aws` host, is signed with AWS SigV4, and identifies the workspace through the `anthropic-workspace-id` header. Metadata keys left out of the body are preserved.

```bash
curl https://aws-external-anthropic.$AWS_REGION.api.aws/v1/vaults/$VAULT_ID/credentials/$CREDENTIAL_ID \
    -H 'Content-Type: application/json' \
    -H 'anthropic-version: 2026-10-21' \
    -H 'anthropic-beta: managed-agents-2026-04-01' \
    --aws-sigv4 "aws:amz:$AWS_REGION:aws-external-anthropic" \
    --user "$AWS_ACCESS_KEY_ID:$AWS_SECRET_ACCESS_KEY" \
    -H "x-amz-security-token: $AWS_SESSION_TOKEN" \
    -H "anthropic-workspace-id: $ANTHROPIC_AWS_WORKSPACE_ID" \
    -d '{
          "display_name": "Example credential",
          "metadata": {
            "environment": "production"
          }
        }'
```